**Q: Where does the word "diligence" in "AI diligence statement" come from? Is there something from Anthropic I can watch about it?**

An AI diligence statement, meaning a disclosure of how AI was used in your work together with your commitment to own the result, relates to Diligence in the 4D framework for AI Fluency. If you want the reasoning behind it, Anthropic's course "AI Fluency: Framework and foundations" includes a video on the importance of diligence. Claude Academy also has a tutorial on writing the statement itself, which covers what to include and how to draft one with help from an AI tool.